**Does everything about a failed Entra sign-in end up in Claude Desktop's log? We use the broker flow on both Windows and Mac machines.**

No. When Claude Desktop on 3P signs in to Microsoft Entra through the OS identity broker (the operating system's native Microsoft sign-in component), the broker keeps its own diagnostic log outside the app. The location depends on the platform:

* **Windows**: Web Account Manager (WAM) events are in Event Viewer, under **Applications and Services Logs → Microsoft → Windows → AAD → Operational**.
* **macOS**: Intune Company Portal writes to the unified log, which you can read in Terminal with `log show`.

Claude Desktop's own log is separate. It records when a brokered sign-in was attempted and the error it returned.